Olu, a web administrator at a travel startup, is asked to create a DNS record proving that the company controls its website name. Before doing so he wants to confirm that the name was really registered from the company's Claude organization, and by whom.

The Compliance API shows this as a `claude_directory_domain_added` activity, one of the Claude directory activity types. It records that an organization added a domain name it intends to prove it controls. Olu calls GET `/v1/compliance/activities` with `activity_types[]` set to `claude_directory_domain_added`, reads the name from the `domain` field (for example "example.com"), and checks `actor`. The activity marks an intention to prove control, and checks of control are recorded under another type, `claude_directory_domain_checked`. These domain names are separate from the organization's email domains.